**`/v1/organizations/tunnels`: the deprecated MCP tunnels surface**

`/v1/organizations/tunnels` is the previous Admin API surface for MCP tunnels on Claude Platform (research preview). It uses the beta header `mcp-tunnels-2026-05-19` and the scope `org:manage_tunnels`. It carries a deprecation notice but continues to work during a migration window. Migrating takes three updates: the path becomes `/v1/tunnels`, the beta header becomes `mcp-tunnels-2026-06-22`, and the scope of the Workload Identity Federation (WIF) token becomes `workspace:manage_tunnels`.